**Does leaving a field out of a Claude Tag update reset it?**

No. Defaults fill in missing match fields when a domain entry (an allow or block rule) is first added to a Bundle, but a later edit preserves whatever it doesn't mention, down to individual fields inside `match`. The body of an edit may hold `match` only, `action` only, or the two together. Turning allow into block, or the reverse, is different: `ports`, `methods`, and `path_patterns` have to travel with the new `action`. These rules govern `POST /domains/{domain_id}` in the Claude Tag API, a beta restricted to Claude Enterprise organizations.